**Q: Our Claude for Government Readiness page flags "Add credits". I figured I'd ask our tenant admin to top us up. Is that the right person?**

No. Only Anthropic can add credits, so neither you as organization owner nor your tenant administrator can clear this check.

An unfinished **Add credits** check means the billing account that your organization draws from needs credits. Until the account has them, every message from a user on a self-managed seat tier is refused. If those users report that nothing they send goes through, this check is one explanation. The tenant administrator is the right contact for a different check, **Raise the organization's spend cap**, since changing caps belongs to that role alone.